# Maintainer's Guide: Updating the Command-Development Skill

The command-development skill in Anthropic's plugin-dev toolkit guides the writing of Claude Code slash commands. It is organized by progressive disclosure: a core SKILL.md file, with references and examples that Claude loads as a task requires. The skill's maintenance guidelines decide where each kind of change belongs.

| Situation | Action |
|---|---|
| The content is a core fundamental | Keep it in SKILL.md, which stays focused on fundamentals |
| The content is a detailed specification | Move it to `references/` |
| A different use case needs illustrating | Add it under `examples/` |
| New fields have been added | Update frontmatter |
| Any wording is written | Use imperative/infinitive form throughout |
| Examples are present | Test that they work with current Claude Code |

**Open work.** The skill's README names four enhancements as remaining and in progress: advanced workflows (multi-step command sequences), testing strategies, documentation patterns, and marketplace considerations (publishing and distribution).

**Reviewing an example command.** The skill's seven best practices for slash commands can serve as review questions:
1. Does the command have one clear purpose?
2. Is its description clear enough to be discovered in `/help`?
3. Are its arguments documented with `argument-hint`?
4. Is `allowed-tools` as restrictive as possible?
5. Have all features been tested thoroughly?
6. Do comments explain any complex logic?
7. Are errors such as missing arguments or files handled?